# Retrospective: one shared workspace, two wrong assumptions about EFS

**Background.** A team ran a support assistant and an internal text-tagging service from a single Claude Platform workspace. The two services used different models, and only the assistant's model required data retention. An admin enabled Enterprise Frontier Safeguards (EFS), the beta offering that gives eligible organizations Zero Data Retention (ZDR), intending it for the assistant alone.

**First assumption: EFS would follow the model.** The admin expected the tagging service to be left out because its model has no retention requirement. On Claude Platform the scope of EFS is the workspace. Once it is on, every request to every model in that workspace falls under it, so the tagging traffic was included. The organization's other workspaces, one of them on Legacy ZDR, were unaffected, because EFS is enabled per workspace.

**Second assumption: everything inside a covered request is covered.** The assistant's Messages API requests used Files API uploads and code execution. EFS covered the requests, but not the uploads or the code execution containers. Data that Claude Platform features store for their own use is outside EFS even within a Messages API request, and the same holds for Batch API results and Claude Managed Agents sessions.

**Actions taken.**

1. The team looked for a per-model setting and confirmed that a workspace can't use EFS for some models while skipping others.
2. It moved the tagging service into a separate workspace without EFS.
3. Each service now selects its workspace by API key. Choosing by workspace ID is the other supported method.
4. The team listed the feature-stored data as outside EFS in its service notes.